**The cost of base64 for large or reused files**

Base64 on the Claude API writes an image or PDF into the request as text, so the whole file goes along in every request that uses it. That makes it a poor fit for a large or reused file. When such a file has no public URL, upload it once with the Files API and send the file ID, a short string naming the stored file. A private 80-page contract that a lawyer asks Claude many questions about is a typical case.